# Worked example: an admin's first two test reviews

Priya, a Claude Ship admin, is setting up Code Review, the Claude Code feature that reviews GitHub pull requests, on two repositories. She opens a test pull request in each, and neither shows a **Claude Code Review** check run.

She goes to **Organization settings > Claude Ship** and verifies that the switch under **Review** is on and that both repositories are listed under **Repositories**. She also confirms that the Claude GitHub App has access to both.

The remaining step depends on the repository. The first uses automatic reviews and its test pull request is a draft, so she marks it ready for review. The second is set to **Manual (@claude review)**, so she comments `@claude review` to start its first review.

Neither review finishes, and she handles them differently.

On the first, the check run's summary reads: "The review session was interrupted before it could finish. A new review of this commit has been queued automatically." Priya doesn't retrigger anything. She waits for the queued review.

On the second, the title is **Code review timed out**, and the summary mentions no automatically queued review. The same handling would apply to **Code review failed**. She has two ways to run it again: post `@claude review` as a top-level comment, or click **Re-run** on the **Claude Code Review** check in GitHub's **Checks** tab. Her pull request isn't from a fork, which is the condition for using **Re-run**, so she clicks it.